# Runbook: merging a critical fix after MCP hard freeze

Hard freeze begins 1 month before a Model Context Protocol (MCP) specification release. From then on only critical fixes are allowed, meaning fixes for a critical security vulnerability or for a correctness or interoperability defect that blocks the release. The primary release manager coordinates each one through a regular pull request. A separate SEP (a reviewed proposal), a sponsor, and a meeting presentation are all unnecessary.

**Confirm eligibility.** The primary release manager checks the change against the hard-freeze criteria. The pull request must document:

- the defect
- why the fix cannot wait for the next release
- the smallest change that fixes it
- the effect on SDKs and release artifacts

**Open the vote.** The primary release manager starts a recorded vote of all eligible Core Maintainers, and more than half of the Core Maintainers must approve. This vote may happen outside the review window. The seven-day period can be shortened, provided every eligible Core Maintainer is told the deadline and the reason.

**Validate.** Maintainers of the affected implementations review the change, and the relevant regression and conformance checks are run. A change to observable protocol behavior also requires updated conformance tests.

**Merge and record.** Once the fix is approved and validated, the pull request is merged. The primary release manager records the vote, the decision, and the validation results, notifies the affected SDK maintainers, and updates the readiness summary and release notes.

**Handle security details separately.** Security-sensitive information follows the security disclosure process. During an embargo the decision and validation record is kept in a restricted channel, and it is published once disclosure permits.